A single-run margin over the quality floor, the minimum eval score a configuration must reach, is weak evidence when it amounts to one point. A measured Claude cost migration illustrates the spread. The winning model and effort configuration scored 11 of 20 on the selection pass, the run on which it was chosen. Three fresh confirm runs of the identical configuration then scored 11, 6 and 11, so a narrow pass on one repeat can sit alongside a 6.